**The renewal command for Docker Compose tunnels**

The renewal command for a Claude Enterprise MCP tunnel on Docker Compose runs from the deployment directory:

```bash
docker compose run --rm -T setup renew-cert --output=dir:/data --renew-before=720h
```

After `data/` is restored from a backup, it updates the server certificate on the first host. Two cases take priority over it. With your own server certificate, copy in the current one. On an added host that doesn't use your own server certificate, copy the certificate from the first host.